A `NoMethodError` can surface in Ruby code that loops over beta Claude API messages and reads `clear_at` or `output_config` from each, after an upgrade to SDK v2 (API version `2026-10-21`). User and assistant messages used to answer `nil` and no longer define those methods. Limit the call to system messages:

```ruby
messages.grep(Anthropic::Beta::BetaSystemMessageParam).map(&:clear_at)
```

The only class with the two methods in v2 is `BetaSystemMessageParam`.